Checking why a Claude response stopped takes a different Java type depending on the endpoint that produced it. Code built on `client.messages()` in the Claude API Java SDK handles the response as a `Message` and its stop reason as a `StopReason`, both from `com.anthropic.models.messages`. Code built on `client.beta().messages()` uses separate versions from `com.anthropic.models.beta.messages`, named `BetaMessage` and `BetaStopReason`.

```java
// response handling for client.beta().messages()
import com.anthropic.models.beta.messages.BetaMessage;
import com.anthropic.models.beta.messages.BetaStopReason;
```